**1M token context window through the Claude apps gateway**

The 1M token context window is available to Claude Code developers who connect through the Claude apps gateway, Anthropic's self-hosted service for routing inference to a model provider. Fable models, Sonnet 5 and later, Haiku 5.5, and Opus 4.7 and later run with that window by default. One version condition applies: for the Fable and Opus models, the 1M default requires Claude Code v2.1.287 or later on the developer machine.